Custom onboarding materials are the analogy Anthropic offers for one way of turning Claude into a specialist. Users package expertise about whatever matters most to them, and Claude draws on it when a task makes it relevant. The package takes the form of a folder containing instructions, scripts, and resources, and Anthropic's name for the feature is Agent Skills.